**Worked Example: An Environment and an Agent in Terraform**

A developer wants a general-purpose assistant on Claude Managed Agents, defined with the Anthropic Terraform provider, which is in beta. Starting a session takes two identifiers, an agent ID and an environment ID, so the configuration declares two resources and two outputs.

The environment is the place where the agent's tools run, here an isolated cloud container:

```hcl
resource "anthropic_beta_environment" "sandbox" {
  name        = "quickstart"
  description = "Cloud sandbox for the quickstart agent."

  config = {
    cloud = {
      networking = {
        limited = {
          allow_package_managers = true
        }
      }
    }
  }
}
```

Limited networking with package managers allowed means that the container reaches package registries and code hosts, and nothing else.

The agent combines a model, a system prompt and tools:

```hcl
resource "anthropic_beta_agent" "assistant" {
  name        = "quickstart-assistant"
  description = "General-purpose assistant with the built-in toolset."

  model = {
    id = "claude-opus-5-6"
  }

  system = "You are a concise, careful assistant."

  tools = [
    {
      agent_toolset_20260401 = {
        configs = [
          { web_search = { enabled = false } },
          { web_fetch = { enabled = false } },
        ]
      }
    },
  ]
}
```

Web search and web fetch are disabled for a reason that comes from the environment. Its limited networking governs those two tools as well, and it lists no `allowed_hosts`, so searches would return no results and fetches no pages.

The outputs make both IDs available after the apply:

```hcl
output "agent_id" {
  value = anthropic_beta_agent.assistant.id
}

output "environment_id" {
  value = anthropic_beta_environment.sandbox.id
}
```

If the developer later edits the system prompt and applies again, the platform publishes a new server-side version of the agent, as it does for any change. The resource exports `version`, which is available for pinning.